During code review on a museum's exhibit-label agent, a reviewer asks two questions about the Python service: where is the access key passed in, and which host will the requests go to? The author's constructor call has no arguments, and the reviewer suspects something is missing.

The call is complete. For Claude Managed Agents on Amazon Bedrock, in beta, the Python SDK client is created like this:

```python
from anthropic import AnthropicBedrock

client = AnthropicBedrock()
```

`AnthropicBedrock` locates credentials through the default AWS credential chain, so none appear in the code. It sends Claude Managed Agents requests to `https://bedrock.{region}.amazonaws.com/anthropic`. The environment supplies the rest: an IAM role's credentials for signing, `AWS_REGION` set to a region where Claude Managed Agents is available, and `AWS_BEARER_TOKEN_BEDROCK` unset.